**What happens to files that Claude made in a project's thread**

Files that Claude created in a project's thread are copied to the project's folder before a disk cleanup removes the thread in Claude Desktop on third-party (3P). A failed copy leaves the thread in place. This applies where project chats are on and the app is version 20.10192.0 or later, and it is how the **Storage** window works when a user deletes inactive chats and tasks there.